**`CLAUDE_CODE_DISABLE_AGENT_PROGRESS_SUMMARIES`**

`CLAUDE_CODE_DISABLE_AGENT_PROGRESS_SUMMARIES` is a Claude Code variable that controls the progress summaries written for subagents, the agents Claude delegates work to. Setting it to `1` turns off those summaries and also the requests that write them. The 2.1.323 release notes (November 12, 2026) listed it and stated that it had been available since 2.1.318.

```
CLAUDE_CODE_DISABLE_AGENT_PROGRESS_SUMMARIES=1
```